Suppose a user types a new request while an agent is running tests through a tool. If the agent runs on Claude Sonnet 5.5 or Claude Haiku 5.5, putting those words in a system message risks having them ignored, since both models might distrust a system message that follows a tool result. The Messages API pattern for them keeps the words in the `user` message that delivers the results, as a final `text` block:

```json
[
  { "role": "user", "content": "Run the test suite and fix any failures." },
  {
    "role": "assistant",
    "content": [{ "type": "tool_use", "id": "toolu_01", "name": "run_tests", "input": {} }]
  },
  {
    "role": "user",
    "content": [
      { "type": "tool_result", "tool_use_id": "toolu_01", "content": "12 passed, 0 failed" },
      { "type": "text", "text": "Also update the changelog before you finish." }
    ]
  }
]
```